**Q: Zoom Video SDK app on macOS: what order do I build things in?**

The macOS Video SDK skill in the partner-built Zoom plugin for Claude lays out a primary implementation path of five steps:

1. The backend issues a short-lived Video SDK token.
2. The macOS app initializes the SDK and the event/delegate bridge.
3. The app joins the session and activates media controls.
4. The app maps participant and media events to desktop windows and views.
5. The app handles leave, shutdown and resource cleanup safely.

Only the first step belongs to the backend. The remaining four take place in the macOS app, starting with SDK initialization before the join and ending with cleanup.